**"Reply in French" plus a lower effort level**

Midway through a Claude conversation, an app inserts a `system` message with text telling Claude to reply in French. Right beside it goes a second `system` message, empty except for `"output_config": {"effort": "low"}`. Because the empty one is adjacent to a system message with content, neither is exempt: both have to satisfy the placement rules for mid-conversation system messages. The empty message is a per-message effort change, in beta on the Claude API for select models.